Ask Aya was drawing attention beyond domestic work, according to Alistair Stephenson, Chief Strategy and Impact Officer at the National Domestic Workers Alliance (NDWA). In a Q&A with Anthropic, he said the AI support tool, which NDWA built on Claude, was increasingly being recognized as a pilot for what's possible when AI is built to serve working people. He added that other industries and workforce communities were already approaching NDWA and asking for help replicating the model for their workers.